Before installing anything, a freelance web consultant wants to know whether one plugin can handle the range of questions his clients ask: where people click, how far they scroll, why phone users struggle and where a checkout loses visitors. The marketplace listing for Microsoft Clarity Skills - Automations.app answers this by naming the topics that its 14 skills cover.

Those topics are aggregate click and scroll heatmaps, session-review planning, segmentation, rage and dead clicks, mobile UX, accessibility, privacy, CRO (conversion optimization), GA4 comparison, funnel diagnosis, experiments and reporting. His four questions map onto that list: clicks and scrolling fall under aggregate heatmaps, trouble on phones falls under mobile UX, and checkout losses fall under funnel diagnosis. Reporting is also among the topics, which bears on the summaries that he sends to clients.